**I assumed the TRES Finance Plugin for Claude Code talks to an MCP server that I have to run myself. Is that right? And does it track how I use it?**

That assumption is mistaken. The TRES Finance Plugin connects to the hosted TRES Finance MCP server, and its Claude marketplace listing gives the address as ai.tres.finance. On tracking, the listing states that the plugin "collects no usage telemetry," meaning data about how the plugin is used. That statement is the listing's own claim. The same listing points to the TRES Finance privacy policy at https://tres.finance/privacy-policy/.